Writing a brief or an article, editing one, and checking a draft against a workspace's Learned Rules are three jobs that one plugin in the Claude plugin marketplace is listed as handling. Its listing places all of this work behind the GrowthX connector. That plugin is GrowthX, which the marketplace entry describes as "GrowthX for Claude".